**Making the Claude apps gateway default-deny by IP**

To have a Claude apps gateway refuse every client address except chosen ranges, list those ranges in `allow_cidrs` under the `access_control` block of `gateway.yaml`. A non-empty list switches the gateway to default-deny, although probes to `/healthz` and `/readyz` stay outside that allow list. To block part of an allowed range, add it to `deny_cidrs`, which is checked before the allow list and wins when both match. Matching uses the client address after `trusted_proxies` resolution, and both lists start out empty.

```yaml
access_control:
  allow_cidrs:
    - 10.0.0.0/8
  deny_cidrs:
    - 10.20.0.0/16
```